# How to ask a leave, benefits or pay question with /policy-lookup

This guide covers the policy-lookup skill in the human-resources plugin of Anthropic's anthropics/knowledge-work-plugins repository.

**1. Start the lookup.** Type the command with a policy topic in place of `$ARGUMENTS`:

```
/policy-lookup $ARGUMENTS
```

Topics such as PTO (paid time off), benefits, travel and expenses all fit. You can also skip the command, since questions like "what's our PTO policy", "how do expenses work" or "can I work remotely from another country" are listed as triggers, along with any plain-language question about benefits, travel, leave or handbook rules.

**2. Find your subject among the common topics.** Vacation, sick leave, parental leave, bereavement and sabbatical fall under PTO and Leave. Health insurance, dental, vision, 401k, HSA/FSA and wellness make up Benefits. Pay schedule, bonus timing, equity vesting and expense reimbursement belong to Compensation.

**3. Phrase it the way you would say it.** The skill's first tip is to use plain language. It rates "Can I work from Europe for a month?" as better than "international remote work policy."

**4. Add the details that narrow the answer.** The second tip is to be specific: "PTO for part-time employees in California" gets a better answer than "PTO policy."

```
/policy-lookup PTO for part-time employees in California
```

**5. Check for an HRIS connection if the question is about you.** An HRIS is a human resources information system, written in the skill as the placeholder `~~HRIS`. When one is connected, the skill directs Claude to pull employee-specific details, including your PTO balance, your benefits elections and your enrollment status.